Reading her project's git log, a graduate student notices a co-author line on commits made with Claude Code. She never configured one, and the name on one commit differs from the rest.

The line is Claude Code's default commit attribution, added whenever the `attribution.commit` setting is unset. Its form is `Co-Authored-By: <name> <noreply@anthropic.com>`, with the model name in place of `<name>`. A commit made with Claude Sonnet 5 ends like this:

```text
Co-Authored-By: Claude Sonnet 5 <noreply@anthropic.com>
```

The odd commit out may have come from a subagent, an agent with its own prompt, tools and model. When a subagent makes the commit, the trailer names the subagent's model. The name can also be `Claude` or `Claude Code` when the exact model can't be identified. To change the text she sets `attribution.commit` in any settings file, and an empty string hides it.